**Which connectors can show MCP Apps on the Artifacts page**

Developers running an MCP server locally won't find its MCP App on the Artifacts page in Claude, even with a correctly marked tool, because only remote connectors are listed there. Being remote isn't enough by itself. Claude also needs the connector to be one of two kinds: a directory connector with the Verified label, or a custom connector. These rules govern global entry points, the tool marks that let people open an app from that page without asking Claude.